A project manager at a legal services team is running the last stretch of a review. She tracks background work, keeps searches and labels tidy, and prepares document sets for delivery. Before trying Claude for this, she checks which tools match her duties.

The Epiq Discover listing in the Claude marketplace offers tools for the Epiq Discover eDiscovery platform, and eight of them fit. For jobs, it has `get_jobs`, `manage_job` and `list_job_templates`; `get_jobs` is the one used to poll the job handle that a long-running operation returns. For productions, it has `create_production` and `list_productions`, and `create_production` requires human approval because it is a destructive tool. Searches are covered by `manage_saved_searches`. For tags and coding, there are `list_tags` and `manage_coding_forms`. Saved searches, tags, coding forms and production templates can be given by name.